An infrastructure engineer starts Claude Code with deny rules on the command line, then asks for a teammate that runs in its own split pane. No pane opens, and Claude Code reports:

```text
The deny rule "<rule>" cannot be handed to a teammate intact, so the teammate was not started. Remove that rule or move it to permissions.deny in settings, then try again.
```

In an agent team, Claude Code passes the lead's command-line deny rules to a split-pane teammate by putting them on the teammate's own command line. If the teammate would read one of those rules differently than the lead does, Claude Code stops instead of starting it. The message names the rule at fault and offers two fixes: remove it, or move it to `permissions.deny` in settings, and then try again.